**Five minutes, then a new token**

Five minutes is how long a SPIRE-issued identity token lasts when nobody has changed the built-in default. Any service that runs longer than that and authenticates to the Claude API through Workload Identity Federation must keep replacing the token as it runs. The token in question is the JWT-SVID, a signed JWT naming the workload's SPIFFE ID, and its default lifetime is governed by SPIRE Server's `default_jwt_svid_ttl`. For the ongoing rotation, a tool such as spiffe-helper refetches the token ahead of expiry.